**Walkthrough: one very long document, from model choice to deletion**

A technical writer wants a book-length guide drafted in a single response and submits it through the Message Batches API, Claude's asynchronous batch interface.

**Choosing the model.** Every Claude model supports batch processing, so an ordinary batch could use any of them. This job also wants extended output, a beta that works only on the Message Batches API and lifts the `max_tokens` cap from 128,000 to 300,000. The beta is narrower than batching itself: it needs a model with a batches ceiling in the output limits table, and on Claude Opus 5.6 and Claude Sonnet 5.6 a request above 128,000 output tokens fails even with the header. The writer picks Claude Opus 5.5 and uses the Python SDK:

```python
import anthropic
from anthropic.types.beta.message_create_params import MessageCreateParamsNonStreaming
from anthropic.types.beta.messages.batch_create_params import Request

client = anthropic.Anthropic()

message_batch = client.beta.messages.batches.create(
    betas=["output-300k-2026-03-24"],
    requests=[
        Request(
            custom_id="database-handbook",
            params=MessageCreateParamsNonStreaming(
                model="claude-opus-5-5",
                max_tokens=300_000,
                messages=[
                    {
                        "role": "user",
                        "content": "Write a comprehensive handbook on relational database design.",
                    }
                ],
            ),
        ),
    ],
)

print(message_batch)
```

**Marking the calendar.** The batch is created on March 3. The API stores the submitted prompt and the generated handbook for at most 29 days from creation, which runs out on April 1. A 300,000-token response can take over an hour, and that processing time comes out of the 29 days because the clock started at creation.

**Clearing up.** On March 5 the writer has the draft saved locally. Processing is over, so the batch can be removed right away with `DELETE /v1/messages/batches/{batch_id}`, substituting the batch's ID. Deleting on any later day of the writer's choosing would be equally valid.